**Q: I listed extra tools in my case's `allowed_tools` and in the skill's `allowed-tools` frontmatter. I assumed that was enough for `claude plugin eval` to grant them, but it isn't. Why?**

Neither field can widen what a run gets. In Claude Code plugin evals, two things are opt-in through flags that you pass for each run:

- `--scaffold` lets a case's `scaffold_script`, which supplies files and git state, run.
- `--allow-tools` makes tools beyond the read-only set available.

A case's `allowed_tools` and a skill's `allowed-tools` can't expand either one, so pass `--allow-tools` on the command. One exception exists: a mod in the plugin can still allow a call that goes beyond a grant, unless Claude Code's built-in guard blocks that call.